How many times should an executor mention one download? With the browser use tool (`browser_toolset_20260801`) on the Claude API, once for each event and no more. A file that starts on one call and finishes five calls later produces two entries in total, with no entries for it on the results in between. A file quick enough to start and end inside the same call produces just one, `download_completed`, because a block allows at most one entry for each `download_id`. These entries live in `state_changes`, the event array of the `browser_state` block.